**Reading the `clean_gone` cleanup script part by part**

The `clean_gone` command in the commit-commands plugin (GitHub repository anthropics/claude-plugins-official) ends with a bash loop that removes [gone] branches, meaning local branches whose remote counterpart has been deleted. This is the script:

```bash
# Process all [gone] branches, removing '+' prefix if present
git branch -v | grep '\[gone\]' | sed 's/^[+* ]//' | awk '{print $1}' | while read branch; do
  echo "Processing branch: $branch"
  # Find and remove worktree if it exists
  worktree=$(git worktree list | grep "\\[$branch\\]" | awk '{print $1}')
  if [ ! -z "$worktree" ] && [ "$worktree" != "$(git rev-parse --show-toplevel)" ]; then
    echo "  Removing worktree: $worktree"
    git worktree remove --force "$worktree"
  fi
  # Delete the branch
  echo "  Deleting branch: $branch"
  git branch -D "$branch"
done
```

**Collecting names.** The opening pipeline keeps only the lines of `git branch -v` that contain [gone]. Then `sed` drops a leading '+', '*' or space, and `awk` prints the first field, which is the branch name. Each name is handed to `while read branch`. With the prefix stripped, regular branches and worktree branches go through the same loop.

**Looking up the worktree.** Inside the loop, the script searches `git worktree list` for the branch name in square brackets and stores the first field, the path, in `worktree`.

**Guarding the removal.** The `if` test has two conditions. The variable must not be empty, and the path must differ from the current repository's top level as returned by `git rev-parse --show-toplevel`. Only then does `git worktree remove --force "$worktree"` run.

**Deleting the branch.** The line `git branch -D "$branch"` sits outside the `if` block, so it runs for every [gone] branch once any worktree has been handled.

Three `echo` lines mark progress: "Processing branch" for each name, "Removing worktree" when a worktree is removed, and "Deleting branch" before each deletion.